Zero data retention, abbreviated ZDR, is an eligibility status that the Claude Messages API holds. The eligibility covers standard API calls for generating Claude responses, such as a basic request that sends a user message and gets an assistant message back. It comes with a qualification: restrictions apply to Covered Models, so a developer should check those restrictions for the model that a request names.